**Q: What does an MCP server put in its reply when it can't finish my request without more input?**

Under the Model Context Protocol proposal SEP-2322, "Multi Round-Trip Requests" (created 2026-02-03, status Final), the server returns an `InputRequiredResult`. In the TypeScript schema it extends `Result` with two fields:

```typescript
export interface InputRequiredResult extends Result {
  inputRequests?: InputRequests;
  requestState?: string;
}
```

`inputRequests` holds the requests the server is issuing, such as an elicitation or a sampling request, and the client must complete them before it can retry the original request. `requestState` is a string that the client hands back to the server on that retry. Both fields are optional. The SEP records the design as accepted, and the current MCP specification is authoritative for any later changes.